**How to hand Claude Code a first task and brief it on a codebase**

Claude Code is described by Anthropic's "Claude Code: Foundations" webinar as an agentic coding tool that lives in the user's terminal and repo. The steps below follow the order of the webinar's first two learning goals.

**Part one: the first task**

1. Install the CLI, the command-line program for Claude Code.
2. Point it at a real repo.
3. Give it a live bug and run the agentic loop. The webinar names four steps in this loop: read, plan, act and observe.
4. Use plan mode. In plan mode, the user reviews the strategy before Claude Code executes it.

**Part two: the codebase**

The webinar's second learning goal is teaching Claude Code how a particular codebase works. It assigns that work to three groups of tools.

1. Treat `claude.md` as the project briefing.
2. Manage context with two commands:

```
/init
/clear
```

3. Encode the team's standards and best practices in skills, plugins and sub-agents.

The two parts address different needs. Part one is about getting a single piece of work done, with a bug as the exercise and plan mode as the point of review ahead of execution. Part two is about the project and the team around that work: `claude.md` carries the briefing, `/init` and `/clear` handle context, and skills, plugins and sub-agents hold the team's standards.